**Q: I only want to change one field of a UI state in the email-agent demo. Can I pass just that field to `uiState.set`?**

Pass the whole object. In the UI State and Components Specification for the email-agent demo (anthropics/claude-agent-sdk-demos), the TypeScript operation below sets or updates the entire state:

```typescript
uiState.set<T>(stateId: string, data: T): Promise<void>
```

Actions and listeners manipulate the full state object with `get` and `set`: read it, change what you need, and write all of it back. This example uses `FinancialDashboardState`, the financial dashboard's interface, and guards against the null that `get` returns for a missing state:

```typescript
const state = await uiState.get<FinancialDashboardState>("financial_dashboard");
if (state !== null) {
  state.income = [];
  await uiState.set<FinancialDashboardState>("financial_dashboard", state);
}
```